**Starting Claude Code for CI and scripts**

For CI and scripted calls, the recommended way to launch Claude Code leaves your customizations out. That means no `CLAUDE.md` instruction file, no auto memory notes written by Claude, and none of your MCP servers, subagents, custom commands, skills, or hooks. Skills located in a directory supplied through `--add-dir` are exempt from this exclusion. The flag that starts Claude Code this way is `--bare`, and the result is called bare mode.